`notifications.webhook_url` and `notifications.secret` are the two settings that configure a webhook callback on a Zoom Scribe batch job. Batch jobs are submitted to `POST /jobs` and return their results asynchronously. The callback is optional: it is not among the required fields, which are `input`, `output` and `config`. The Scribe skill in the partner-built Zoom plugin (anthropics/knowledge-work-plugins) lists the URL and the secret together as the webhook configuration.